**When a Claude Code cloud session won't start or lacks a tool**

A Claude Code cloud session that fails to start, or that starts without something its setup script was meant to install, may have a script that ended with a non-zero exit code. The setup script is the Bash script run before Claude Code launches, and it's required to exit zero. For installs that aren't critical and fail only now and then, protect the script by ending those commands with `|| true`.